**testdino-mcp**

testdino-mcp is the single entry in the Plugins & Integrations table of the TestDino Plugins README. The table describes it as a "Remote MCP server for AI coding agents" and gives its status as Stable. Its code lives in the GitHub repository testdino-hq/testdino-mcp, which the README also links among TestDino's ecosystem resources as the MCP server's code.